**Reference card: the `model` field of a Claude Managed Agents agent**

Every agent in Claude Managed Agents (beta) must name the Claude model that powers it. This card covers the accepted shapes, the valid IDs and the defaults.

**Two accepted shapes**

- A string holding only the model ID: `"claude-opus-5-6"`
- An object holding the ID plus settings:

```json
{"id": "claude-opus-5-6", "speed": "standard", "effort": "high", "inference_geo": "global"}
```

Use the string when the ID is all that needs stating, and the object when `speed`, `effort` or `inference_geo` needs a value.

**Supported model IDs, grouped by generation**

- 5.6 and 5.5: `claude-opus-5-6`, `claude-sonnet-5-6`, `claude-opus-5-5`, `claude-sonnet-5-5`, `claude-haiku-5-5`
- 5.2 and 5.1: `claude-fable-5-2`, `claude-mythos-5-2`, `claude-fable-5-1`, `claude-mythos-5-1`
- 5: `claude-fable-5`, `claude-mythos-5`, `claude-opus-5`, `claude-sonnet-5`
- Preview: `claude-mythos-preview`
- 4.x: `claude-opus-4-8`, `claude-opus-4-7`, `claude-opus-4-6`, `claude-sonnet-4-6`, `claude-opus-4-5-20251101`, `claude-haiku-4-5-20251001`

**What happens to omitted settings**

Creating an agent returns the submitted configuration with defaults filled in for any `model` fields that were skipped. When an example agent was created with just the string `"claude-opus-5-6"`, the returned object included `"effort": {"type": "medium"}` and `"speed": "standard"`. Those values come from an example for that model, so read the response to see what another model receives. Alongside the echoed settings, the response carries the agent's `id`, a `type` of `"agent"`, its `version`, and `created_at`, `updated_at` and `archived_at`.

**One-session changes**

A session can override `model` without altering the agent. The override replaces the whole object, so the agent's `effort` is dropped unless the override sets `effort` itself.